**Disabling a federation rule for a workspace from the shell**

To switch off a workload identity federation rule for one workspace from a terminal, set `FEDERATION_RULE_ID` to the rule's ID and `WORKSPACE_ID` to the workspace's ID. Put an `org:admin`-scoped OAuth access token, not an Admin API key, in `ANTHROPIC_API_KEY`, because that variable supplies the Bearer credential. Then send the DELETE:

```bash
curl https://api.anthropic.com/v1/organizations/federation_rules/$FEDERATION_RULE_ID/workspaces/$WORKSPACE_ID \
    -X DELETE \
    -H 'anthropic-version: 2026-10-21' \
    -H "Authorization: Bearer $ANTHROPIC_API_KEY"
```

The command calls the Claude API endpoint named Remove Federation Rule Workspace.